**`include_system_cas` or `ca_file`: matching the setting to the CA**

`upstream.tls.include_system_cas`, set to `true`, lets the proxy of a Claude Enterprise MCP tunnel trust an `https://` OAuth authorization server in two cases: a public certificate authority (CA), or a CA that you added to the proxy's image.

```yaml
upstream:
  tls:
    include_system_cas: true
```

`upstream.tls.ca_file` handles any other private CA. Set it to a bundle that holds that CA and is mounted in the proxy's container, and leave in place any CA the bundle already contains.